The weekly call report at a dental group has had blank columns since a migration. Dana, the analyst who maintains the pipeline, needs to learn why values that used to arrive have vanished.

"Data fields missing after migration" is one of the problems in the Zoom Phone troubleshooting guide of the Zoom Plugin, a partner-built Claude plugin in the anthropics/knowledge-work-plugins repository. Its checks look for code that has not caught up with the migration:

- Does the code expect only the old fields, `call_logs` and `call_path`?
- Does the endpoint path still point to legacy call log URLs?
- Does the webhook processor support `call_element_id` fields?

Dana can search her codebase for `call_logs` and `call_path`, review the URLs that her requests use, and then read the webhook handler to see whether it accepts `call_element_id`. A yes to either of the first two questions, or a no to the third, marks something to fix.